**Tracing a daily listing of `safeguards-data/media/` from setup to removal**

This walkthrough follows one S3 Inventory report in a customer-held bucket for Enterprise Frontier Safeguards (EFS), as the Terraform setup arranges it.

**Setup.** Terraform creates `anthropic-safeguards-media` as the last of four inventories. By then `depends_on` has put in place `BucketOwnerEnforced` ownership, a public access block with all four settings `true`, `Enabled` versioning, `aws:kms` default encryption using the file's own key with `bucket_key_enabled = true`, and the lifecycle rules. The bucket policy comes next, followed by the five roles for retained data. Each resource before those roles is marked `prevent_destroy = true`, a protection that ends if its block is deleted from the file.

**Contents.** The inventory runs `Daily`, writes `Parquet`, and sets `included_object_versions = "All"`. Its optional fields are:

```hcl
inventory_fields = ["Size", "LastModifiedDate", "ETag", "StorageClass", "IsMultipartUploaded", "EncryptionStatus"]
```

The other three share these settings. This one and `anthropic-safeguards-slab` deliver to `safeguards-data/inventory` in the same bucket; `anthropic-slab` and `anthropic-media` deliver to `inventory`.

**Delivery.** The write is permitted by the statement `S3DeliversInventoryReports`, which gives `s3.amazonaws.com` just `s3:PutObject` on those two report folders. It applies only if `aws:SourceArn` is this bucket, `aws:SourceAccount` is its account, and `s3:x-amz-acl` is `bucket-owner-full-control`.

**Use.** Anthropic's `maintenance` role reads the report with `s3:GetObject`.

**Removal.** A fixed rule expires the current report after 14 days and its noncurrent version after 3, the same noncurrent period that applies to `slab/` and `media/` at the top level and under `safeguards-data/`. Two rules cover the whole bucket: one aborts incomplete multipart uploads 7 days after initiation, and `anthropic-expire-delete-markers` sets `expired_object_delete_marker = true`.